Lena's script loops over the chat, Claude Code and Cowork numbers for each skill, reading one field name from all three. The chat column comes back empty every time.

The Claude API's Get Skill Usage endpoint (`GET /v1/organizations/analytics/skills`, for Claude Enterprise organizations with a `read:analytics` key) counts different units on different surfaces. Chat usage is measured in conversations, while Claude Code and Cowork usage is measured in sessions:

```json
{
  "chat_metrics": { "distinct_conversation_skill_used_count": 0 },
  "claude_code_metrics": { "distinct_session_skill_used_count": 0 },
  "cowork_metrics": { "distinct_session_skill_used_count": 0 }
}
```

Lena's fix is to read `distinct_conversation_skill_used_count` from `chat_metrics` and `distinct_session_skill_used_count` from `claude_code_metrics` and `cowork_metrics`. Her column headings should also say which unit each number uses.